Pronunciation feedback for a language school runs in its own Claude workspace. The developer fetches that workspace's caps, gets back a single short row, and ships it as the complete picture for the load balancer.

By default, `/v1/organizations/workspaces/{workspace_id}/rate_limits` in the Rate Limits API answers a narrower question: which limits does this workspace override? Values inherited from the organization are left out. Passing `include_inherited=true` adds them, so one request returns the limits that apply. In Python, with Admin API credentials:

```python
import anthropic

client = anthropic.Anthropic()
rate_limits = client.organization.workspaces.rate_limits.list(
    "wrkspc_01JwQvzr7rXLA5AGx3HKfFUJ",
    include_inherited=True,
)
for entry in rate_limits:
    for limit in entry.limits:
        print(f"{limit.type}: {limit.value} ({limit.source.type})")
```

`source.type` is `workspace` for a stored override and `organization` for an inherited value. The parameter defaults to `false`.